The lobby screen of a co-working space has room for one welcome line. Its PHP backend asks Claude for that line, and the current loop echoes every piece of text in the response. The developer wants the first piece only and is tempted to grab element zero of the array.

With the Anthropic PHP SDK, element zero is the wrong shortcut. `$message->content` is an array of blocks of mixed types, and `content[0]->text` throws if the first block is not a `TextBlock`, for example when extended thinking puts a `ThinkingBlock` first. Keeping the type-guarded loop and leaving it at the first match does the job:

```php
foreach ($message->content as $block) {
    if ($block->type === 'text') {
        echo $block->text;
        break;
    }
}
```

`break;` is the whole difference. Without it, the same loop prints every text block in the response.